**Q: I'm an analyst deciding where Claude Data dashboards fit. Should I try to do a full deep-dive investigation inside one?**

That isn't what they're built for. Dashboards in Claude Data are made for quick, exploratory questions, the kind where you want to see how this week's signups compare with last month's. You ask in plain language, Claude writes and runs the queries against your connected data, and you look at the result. Once a question calls for deeper analysis, send the dashboard to another tool and carry on with the work there. In practice, the Claude Data dashboard handles the first look, and your other tool handles the extended investigation that follows.